**Q: I operate a Claude Code self-hosted runner and have log alerts on the phrases `may be severed` and `NOT reaching the child`. They have been silent since we upgraded. Can I take that as good news?**

No, because those alerts can't fire anymore. Claude Code 2.1.352 (December 17, 2026) made a breaking change to the self-hosted runner's log text, and both phrases were removed. Silence from those alerts tells you nothing about the runner's health on that version.

Update the alerts to look for `WARNING` lines that contain either of these phrases:

```
NOT delivered
never acked
```

Any alert that still matches `may be severed` or `NOT reaching the child` needs this update.